**Q: Which ID goes in `custom_tool_use_id`? I'm handing a custom tool's output back to a Claude Managed Agents session with the Ruby SDK.**

A: Use the `id` of the `agent.custom_tool_use` event, the event in which the agent called your tool. Send it in a `user.custom_tool_result` event through the beta `send_` method, with the output as content blocks:

```ruby
client.beta.sessions.events.send_(
  session.id,
  events: [{
    type: "user.custom_tool_result",
    custom_tool_use_id: "sevt_abc123",
    content: [{type: "text", text: "All 42 tests passed."}]
  }]
)
```

Before you execute anything, read `evaluated_permission` on that same `agent.custom_tool_use` event. If it's `ask`, the call has to be confirmed before the tool runs. If it's `deny`, don't run the tool and don't answer the call.